An appliance maker runs a help bot that sends the whole product manual to Claude along with each customer question. The manual never changes, yet it makes up most of every request, and the developer wants a smaller bill.

Prompt caching in the Claude API exists for this case: it caches large context, such as a long document in the system prompt, to reduce costs. Caching matches on the prefix, meaning the leading part of the request, so the manual has to stay identical byte for byte between calls. In the Python SDK the developer can mark the manual's block with `cache_control`:

```python
import anthropic

client = anthropic.Anthropic()
manual_text = "You are an expert on this large document..."
response = client.messages.create(
    model="claude-opus-5-6",
    max_tokens=16000,
    system=[{"type": "text", "text": manual_text,
             "cache_control": {"type": "ephemeral"}}],
    messages=[{"role": "user", "content": "Summarize the key points"}]
)
```